A project-scoped install of Anthropic's law-student plugin can read only files in the current directory, which matters when documents sit in Downloads, Documents or Dropbox. A working directory inside a project therefore triggers a single warning and a choice: pause to reinstall user-scoped as QUICKSTART.md describes, or carry on and move files into the folder. Nothing is said if the working directory is the user's home directory. The `cold-start-interview` skill in the claude-for-legal repository calls this its install scope check.